# Three clocks that run on a Safety Case

A Safety Case in Enterprise Frontier Safeguards (beta) is Anthropic's request that your team investigate a set of messages. It arrives in an Amazon S3 Case bucket at `review-cases/<id>.json`. Consider this excerpt:

```json
{
  "status": { "type": "open" },
  "created_at": "2026-11-23T18:42:07Z",
  "updated_at": "2026-11-23T18:42:07Z",
  "derived_data_object_keys": []
}
```

A full file also has `schema_version`, `id`, `workspace_id`, `policy_categories`, `enforcement_action` and `transcripts`, and later schema versions can add fields. The empty `derived_data_object_keys` list means that Anthropic added no extra files about this case.

**Seven calendar days to respond.** The count starts at `created_at`, the UTC time of sending, which puts the end of this window on November 30. `updated_at` records only Anthropic's latest change to the file and is not the basis for the deadline. Without a valid response in time, the case closes as `window_ended` in `status.reason.type`.

**Up to 30 days for the evidence.** Transcripts, the readable copies of messages under `transcripts/flagged/`, expire after at most 30 days. Copy any that you need beyond that to other storage. Each entry in `transcripts` gives an `item_id` (the `id` of the Messages API response), possibly a `user_profile_id`, and an `object_key` that locates the Transcript. A copy job should skip a `null` key, which means Anthropic kept no copy, and should tolerate an object that isn't there. Expect the key's folder to be the workspace's UUID instead of its `wrkspc_` ID, or `default` for messages that name no workspace.

**2,555 days for the record.** Files in `review-cases/`, `review-notices/` and `review-responses/` expire after about 7 years by default. A case file read a year later therefore lists Transcripts that have already expired.